**Q: I do most of my dev work in Code inside Claude Desktop (Claude for Government). Anything extra to handle when I migrate to a new workstation with the zip export?**

Yes. Code, the part of Claude Desktop for software work, needs two extra steps on top of copying the exported zip file. First, copy the folders you work in to the new workstation and put them in the same place they occupied on the old one. Second, open each of those folders in Code and select **Trust workspace**.

Do both before importing. After that, go to Settings, open **Import and export**, select **Import**, then **Choose file**, and pick the zip. The move feature has to be allowed by your organization.